**Equal solve rate, 14% cheaper per success**

Two models can tie on accuracy and still differ in what each success costs, which is why Claude Platform models are best compared on cost per completed task rather than per token. Anthropic recorded such a tie on 478 SWE-bench Pro coding problems: the share solved was the same, yet the newer model cost 14% less per solved task when priced as a customer is billed. The older model was Claude Opus 4.7 and the newer one Claude Opus 4.8, each measured in a single run at its shipped defaults.